A developer at a meal-planning startup spent an afternoon scoring her Claude-powered recipe assistant with a script in a scratch folder. Three months later the team rewrote the prompt, and nobody could find the script or its test cases.

The `/claude-api build-eval` workflow, a command of the claude-api skill, is designed to prevent this loss. It builds an eval, meaning a set of input examples, a way to run the app on each one, and a way to grade each output. An eval is only useful if it can be rerun on the next model, on next quarter's traffic, or after the next prompt rewrite. The workflow therefore ends by making the eval durable. It asks whether to commit the eval, with committing as the recommended choice, then stages the files, writes the `.gitignore` lines and makes the commit.